Tomás inspects rental flats and had twelve photos of one kitchen that he wanted Claude to review together. In the claude.ai interface he had been splitting them across several turns and repeating his instructions each time.

Two different image limits applied at the time of the Claude Cookbook guide "Retrieval augmented generation" (July 2, 2024, written for older Claude 3 models). The claude.ai interface accepted 5 images per turn. The Claude API allowed up to 20 images per request.

Under those limits, twelve photos took at least three turns in claude.ai, while a single Claude API request could hold all twelve. A set of 30 photos exceeded both limits and needed at least two API requests. Both numbers describe July 2024 and the Claude 3 models of that period.